# Four mistaken assumptions about Claude computer use

The computer use tool lets Claude request screenshots, clicks and keystrokes that your application carries out. These assumptions cause trouble in integrations on the Claude API.

**"The earlier tool versions stopped working when the toolset arrived."** The beta versions `computer_20251124` and `computer_20250124` run without changes on the models listed for each. The upgrade becomes necessary before you adopt a model that accepts `computer_toolset_20260801` but not your version, such as Claude Opus 5.6. Make the migration changes together.

**"My other beta headers can stay."** One cannot. Combining `fine-grained-tool-streaming-2025-05-14` with the toolset yields a 400 error. Deleting the header alone switches fine-grained streaming off silently, so set `eager_input_streaming: true` on every user-defined tool that needs it.

**"Claude's coordinates are screen coordinates."** They refer to pixels in the screenshots you returned. Applied unscaled to a display of another size, they produce clicks offset consistently in one direction. Scale by the ratio of screen size to screenshot size first, and allow for the 2x device pixel ratio on macOS Retina displays.

**"A requested action can go straight to the mouse."** Check first that it is safe and valid. This Python function rejects an out-of-bounds click:

```python
display_width, display_height = 1024, 768

def validate_action(action_type, params):
    if action_type == "left_click" and "coordinate" in params:
        x, y = params["coordinate"]
        if not (0 <= x < display_width and 0 <= y < display_height):
            return False, "Coordinates out of bounds"
    return True, None
```

After the action runs, wait briefly (0.5 seconds, for example), since some applications need time to update. Log the action's type, parameters and result so that failures can be traced later.